**Isn't top-level `input_tokens` just the size of the final prompt?**

*That's how I've been reading it on Messages API responses that use the advisor tool.*

No, it is a sum. With the advisor tool (beta), every top-level `usage` field, including `input_tokens`, `output_tokens` and `cache_read_input_tokens`, adds that field across all iterations of the executor, the model doing the task. Later iterations re-send the growing conversation, earlier output included, so the summed input exceeds any single prompt.

One response might list these in `usage.iterations`:

| Iteration | `input_tokens` | `output_tokens` |
| --- | --- | --- |
| Executor | 412 | 89 |
| Advisor | 823 | 1,612 |
| Executor | 1,348 | 442 |

The top level then reports 1,760 input tokens and 531 output tokens. The advisor's 823 and 1,612 appear only in the array.